Priya has inherited an iPhone app that embeds Zoom meetings, and joining fails now and then. She has an afternoon free and wants a short list of basics to rule out before she spends hours stepping through code.

The Meeting SDK iOS 5-Minute Preflight Runbook fits that moment. It belongs to the partner-built Zoom plugin for Claude and lives in the GitHub repository anthropics/knowledge-work-plugins at `partner-built/zoom-plugin/skills/meeting-sdk/ios/RUNBOOK.md`. Its opening instruction is "Use this before deep debugging," and it applies to integrations of the Zoom Meeting SDK on iOS.

Priya should know its standing. The runbook describes itself as an operational convention that is recommended, not a required skill file. The entrypoint of the skill is `SKILL.md`, so the runbook serves as a checklist alongside it.